**Q: Two Claude Code plugins, `session-report` and `receipts`, both seem to analyze my sessions. How do I pick between them?**

A: They read the same transcripts and answer different questions. The `session-report` plugin answers "where am I wasting tokens". It looks at things like cache hit rates and expensive prompts, and it hands you a list of optimizations. Install it if your goal is to make your usage cheaper. The `receipts` plugin answers "was this worth it". It reports what shipped, in which projects, and against what spend. Install that one if your goal is to explain why the usage was worth paying for.